# Display Problems in the Zoom Video SDK UI Toolkit (Web)

The Zoom plugin is a partner-built Claude plugin for planning, building and debugging Zoom integrations, kept in the anthropics/knowledge-work-plugins repository on GitHub. Its ui-toolkit skill contains a troubleshooting page titled "Common Issues", which offers quick diagnostics for the Zoom Video SDK UI Toolkit on the web. Three of its entries deal with how and where the toolkit's interface gets drawn.

The first is missing styling. If the CSS does not load, or the interface appears unstyled, the page says to make sure that the toolkit's stylesheet is imported from this path:

```
@zoom/videosdk-ui-toolkit/dist/videosdk-zoom-ui-toolkit.css
```

Projects that use a bundler have a second thing to verify, namely that CSS handling is enabled. The page names Vite and Next.js here.

The second is missing space. An interface that renders blank or cropped is commonly traced, according to the page, to a container that has no height, a situation it describes as common in flex layouts. The remedy is an explicit height on the container, and the page's example is `height: 100vh`.

The third is the wrong environment. Server-side rendering (SSR) means that page code runs on the server before it reaches the browser. With SSR or Next.js, the toolkit can produce errors such as "window is not defined". For these the page prescribes loading the UI Toolkit only on the client, through a dynamic import placed in a client component.

Each symptom points to its own check: an unstyled interface to the stylesheet and bundler, a blank or cropped one to the container's height, and a `window` error to where the toolkit is loaded.